A junior developer at a regional bank has pasted the same instruction text into four separate model calls, one for each audience, and keeps the answers in four variables. Adding a fifth audience means copying the whole block again.

The parallelization example in the Claude Cookbook notebook "Basic workflows" (December 19, 2024, Python) replaces that repetition with one call. Parallelization runs independent subtasks as concurrent LLM calls. The notebook's helper has the signature `parallel(prompt: str, inputs: list[str], n_workers: int = 3) -> list[str]`. The example passes one shared prompt string and a list of input strings named `stakeholders`, and it stores the returned list in `impact_results`.

```python
impact_results = parallel(
    """Analyze how market changes will impact this stakeholder group.
    Provide specific impacts and recommended actions.
    Format with clear sections and priorities.""",
    stakeholders,
)
```

A fifth audience then becomes one more string in `stakeholders`. The notebook labels its code as a sample of core concepts, not production code.